**`The answer was not the server's. A proxy may have answered in its place.`**

Claude Code shows this message when a reply did not come from the server, and it suggests that a proxy may have responded instead. Recovery takes two steps. First, check that your proxy or network lets `api.anthropic.com` through. Then run the Remote Control command again:

```
claude remote-control
```